**I'm new to the Data Analyst plugin and want to match its dashboard look in my own page. What background and text colors does /build-dashboard use?**

The `/build-dashboard` skill in Anthropic's Data Analyst plugin uses three background layers and three text colors, all set as CSS variables on `:root`.

```css
--bg-primary: #f8f9fa;
--bg-card: #ffffff;
--bg-header: #1a1a2e;

--text-primary: #212529;
--text-secondary: #6c757d;
--text-on-dark: #ffffff;
```

The page body takes `--bg-primary`, the cards take the white `--bg-card`, and the dark header bar takes `--bg-header`. Body text uses `--text-primary`, quieter text such as KPI (headline metric) labels and table headers uses `--text-secondary`, and the white `--text-on-dark` is for text in the header.